Not everyone wants to connect their mail to Claude, and a voice profile can still be built without doing so. Exported sent emails and documents the person is proud of can serve as the samples. In Claude Cowork, those files go in a folder such as `Personal / Writing-Samples`, which is set as the working folder. With connectors linking Claude to the person's tools, the "Write in my voice" workflow doesn't require that folder.